**Why does the Claude Code iMessage plugin steer people toward an allowlist instead of pairing?**

The plugin's `/imessage:configure` skill argues that pairing has no upside for iMessage and a clear downside. Under the `pairing` policy, senders get a code by auto-reply, while an allowlist is a list of handles you approve yourself.

Its reasoning starts from the fact that the plugin reads your personal `chat.db`, the Messages database on your Mac. You already know the phone numbers and email addresses of the people you would allow, so there is no ID-capture problem for pairing to solve. The downside is that every contact who texts that Mac gets an unsolicited auto-reply. The skill therefore recommends building the allowlist with `/imessage:access allow <handle>`.